Auto mode in the standalone Claude Science desktop app has Claude approve its own actions instead of asking the member to approve each one. An organization setting lets members use it. The Claude Compliance API records changes to that setting in the `updates` array of a `ClaudeOrganizationSettingsUpdated` activity, listed by `GET /v1/compliance/activities`.

```json
{
  "type": "claude_science_auto_mode_enabled",
  "current_value": true,
  "previous_value": false
}
```